A script that reads the source of each inherited channel setting and then fetches the workspace it names can hit a dead end in the Claude Tag API, a beta for Claude Enterprise organizations only. The source says `slack_workspace`, yet Get Slack Workspace answers `404` for its ID. This happens with a channel stored under a Slack Enterprise Grid's ID instead of a workspace's. The place to look is claude.ai, because the inherited value is a setting that an owner stored on the Grid itself.